**Choosing a location when creating Notion objects**

Where a new Notion object lives has to be decided in the request that creates it. According to the notion-api skill's reference in Anthropic's claude-tag-plugins repository, the location is set a single time during creation and "can't be changed via the API." Every object carries this location in a field named `parent`. For pages, the field appears in the body of the create call and is absent from the body of the update call:

```
POST /pages         {parent, properties, children?, icon?, cover?}
PATCH /pages/{id}   {properties?, archived?, icon?, cover?}
```